A developer moving from the Messages API might look for a place in an agent definition to enable, disable or configure Claude's reasoning, and will find none. The `thinking` field that Messages API requests accept is absent there. This is how Managed Agents works: the product sets the configuration on the developer's behalf and keeps thinking permanently on. The adjustment that remains is effort, set on the model that the agent uses.